A finance director at a gym chain let an annual subscription roll into its second year. Now his spreadsheet still shows last year's cancellation date, which is useless.

The renewal-tracker skill, part of the commercial-legal plugin in Anthropic's claude-for-legal GitHub repository, avoids this by keeping two fields. It stores `initial_term_end` for the record but computes cancel-by dates from `current_term_end`, because after year one only the current term end gives a correct date.

When the cancel window passes with no notice given, the skill has Claude prompt:

> This contract auto-renewed on [date]. Update the register: new `current_term_end` is [date + renewal period], new `cancel_by_effective` is [computed], new `send_by_effective` is [computed]. Confirm?

`cancel_by_effective` is the last business day on which notice is effective, and `send_by_effective` is the date to send it. The director reviews the proposed dates and confirms.